A Claude API Message Batch is finished when its `processingStatus` equals `'ended'`. PHP code that has created a batch waits for that value by polling, meaning it fetches the batch again and again by ID until the status matches. The PHP SDK method that does the fetching is `retrieve()` on `$client->messages->batches`.

```php
$batch = $client->messages->batches->create(requests: [...]);
while ($client->messages->batches->retrieve($batch->id)->processingStatus !== 'ended') {
    // wait, then check again
}
```